**I'm fairly new to the Claude Java SDK. I have a raw JSON schema for structured outputs, but which part of the request does it belong in?**

It belongs in the output config, wrapped twice. The `JsonOutputFormat.Schema` goes into a `JsonOutputFormat` through `.schema(schema)`, and that format goes into an `OutputConfig` through `.format(...)`. Hand the config to `MessageCreateParams.builder().outputConfig(outputConfig)` and send the params with `client.messages().create(createParams)`. This is the Java form of the Claude API's `output_config.format` field, which makes Claude's response follow your schema.

```java
AnthropicClient client = AnthropicOkHttpClient.fromEnv();

JsonOutputFormat.Schema schema = JsonOutputFormat.Schema.builder()
    .putAdditionalProperty("type", JsonValue.from("object"))
    .putAdditionalProperty("properties",
        JsonValue.from(Map.of("name", Map.of("type", "string"))))
    .putAdditionalProperty("required", JsonValue.from(List.of("name")))
    .putAdditionalProperty("additionalProperties", JsonValue.from(false))
    .build();

OutputConfig outputConfig = OutputConfig.builder()
    .format(JsonOutputFormat.builder().schema(schema).build())
    .build();

MessageCreateParams createParams = MessageCreateParams.builder()
    .model(Model.CLAUDE_OPUS_5_6)
    .maxTokens(1024)
    .outputConfig(outputConfig)
    .addUserMessage("Extract the name: John Smith (john@example.com)")
    .build();

client.messages().create(createParams);
```